A freelance developer named Tobias has agreed to build a client portal that looks up a Zoom meeting and then follows it live. He has the Zoom plugin for Claude installed and wants to know which of its skills cover the job and which to use first.

The partner-built plugin, found in the anthropics/knowledge-work-plugins GitHub repository, answers this in its "Meeting Details with Event Subscription" use case. Two skills are chained in a fixed order. The first is `zoom-rest-api`, whose purpose is to retrieve meeting details. The second is `webhooks`, whose purpose is to subscribe to and receive meeting events. The order matches how the app runs: Tobias's portal fetches and stores the meeting's information through the REST API, and the webhook events then report what happens to that meeting, such as its start, its end and participants coming and going.